**The view-pdf skill: purpose and tools**

The view-pdf skill belongs to the pdf-viewer plugin in Anthropic's GitHub repository anthropics/knowledge-work-plugins. It is an interactive PDF viewer that relies on a local PDF server. The server renders a document in a live viewer, where the user and Claude can annotate, highlight, stamp, fill form fields, place signatures or initials and review markup together, with real-time visual feedback.

The skill draws a firm line around its purpose. It tells Claude to open the viewer when the user wants interactivity, as in "Show me this contract" or "Stamp this CONFIDENTIAL". Pure ingestion, meaning requests that only need the content read, goes to the native Read tool. Summarizing a PDF, reporting what page 5 says and extracting a table all fall on that side. The skill explains that the viewer's value is in showing the user the document and collaborating on markup, not in streaming text back to Claude.

Three tools do the work. `list_pdfs` takes no arguments and lists the available local PDFs along with the allowed local directories. `display_pdf` opens a PDF in the interactive viewer. `interact` carries every follow-up action once the document is open.

An identifier called `viewUUID` links the second tool to the third. `display_pdf` returns it, and the skill instructs Claude to pass it to every `interact` call. The same instructions limit `display_pdf` to one call per document. A second call creates a separate viewer, and `interact` calls made with the new UUID won't reach the viewer that the user is looking at.